**From a picture of a metal part to a STEP file**

A user has an image of a metal part, such as a bracket, and wants a 3D model in STEP, an industry standard file format for 3D models. An app can accept the image through drag and drop, then run a fixed series of calls to Claude to produce the file. This example application is named "Image to CAD", and it shows a workflow in practice.